**Will existing scripts break if we add identity provider logins?**

A script that authenticates to your self-hosted Claude Managed Agents server with the server API key keeps working after the server starts to accept tokens from an OpenID Connect identity provider. The two methods coexist. Callers who present an identity provider token get their roles by group. The optional feature that provides this is single sign-on, available when you host the server and absent from the hosted service.